**Q: Why did Claude Fable 5 read half the project and deliberate at length over a trivial rename? We pin everything to `xhigh` because more effort is always better, right?**

Not for every job. Effort is the setting that trades intelligence against latency and cost. At higher levels, Claude Fable 5 often delivers excellent verification behavior, sophisticated reasoning and its most rigorous output, which pays off on hard problems. On routine work, though, those same levels can lead it to collect more context and deliberate more than the task requires, and your rename is an example. Keep `xhigh` for the most capability-sensitive workloads, use `high` for most tasks, and run routine work at `medium` or `low`.